**Why removing tool definitions can cost tokens**

Taking tool definitions out partway through a conversation may end up more expensive in tokens than leaving them in. With most providers the `tools` array belongs to the cached prompt prefix, so an addition or a removal invalidates that cache, and the miss can outweigh what the removal saved. A Model Context Protocol (MCP) host that loads definitions on demand, known as progressive discovery, has to account for this interaction with prompt caching.